**Requests** and **Tokens** on the Claude Console's User profiles page include traffic that a linked customer pays for under Claude Platform OAuth linked billing (beta). **Your spend** doesn't: a customer-paid request adds nothing to it. That figure is only your own cost for the profile's requests, measured before Anthropic applies any credits. What the customer paid, and the customer's rates, aren't displayed on the page.